A startup founder who pays for his small team's tooling doesn't want to study tables. He wants a handful of headline observations about his Claude Code week, with numbers he can compare at a glance.

Anthropic's session-report skill, in the anthropics/claude-plugins-official repository, sets aside a place for that. The report template has a block marked `<!-- AGENT: anomalies -->`, and the skill tells Claude to fill it with 3–5 one-line findings. Wherever possible, figures are expressed as a percentage of total tokens. The total is computed from the JSON of the skill's analyzer, `analyze-sessions.mjs`, as:

```
overall.input_tokens.total + overall.output_tokens
```

A finding about one project therefore states its share of that combined input and output total, as in the skill's example of a project that "consumed 41% of the week across just 3 sessions".